**Holding a `wait` call (async tools, Claude Messages API)**

Holding a `wait` call means that your application leaves Claude's call to the wait tool unanswered for a while. The response containing the call has already returned, so nothing stays open during the hold. It ends at the first of three events: a running call has a result to send, the user sends a message, or the time limit passes. A hold applies only when some call is running and the response calls no other tool.